The document with `id: teacher_plan` is the integrated, teacher-facing lesson plan that Anthropic's `k12-lesson-differentiation` skill produces for science. It has a maximum of 5 pages, which in practice is a length budget of about 2,000 words rendered. It is organized by phase and reproduces the phase structure of the lesson being adapted, for example Launch Phenomenon → Investigation → Sensemaking Discussion → Explanation Task → Synthesis → Exit Ticket. Phases absent from the original lesson are not to be invented.